**`agent` on a session thread**

In the Claude API's beta sessions endpoints, the `agent` field of a Managed Agents session thread holds the resolved agent definition for that thread. It is a snapshot of the agent taken at thread creation time. The value has one of three shapes, told apart by `type`:

- `"agent"`: `BetaManagedAgentsSessionThreadAgent`
- `"advisor"`: `BetaManagedAgentsAdvisor`
- `"inline"`: `BetaManagedAgentsInlineAgent`